**Q: When a customer asks for a one-time variation, I update the agent, start the session, then update it back. Feels clumsy. Is there a cleaner pattern in Claude Managed Agents?**

There is: `agent_with_overrides`. Session creation accepts the `agent` parameter in three forms: a string ID, a `{"type": "agent"}` object that can pin a version, and this third form, which replaces parts of the agent's configuration for a single session.

Your update-and-revert routine creates a new agent version with each change. An override leaves the agent resource untouched and creates no version, so it suits a change such as a different model or an extra tool that only one session needs. Keep `POST /v1/agents/{id}` for changes meant to become part of the agent itself. One caution: an overriding value replaces the agent's value in full, so a `tools` override must list every tool.